Tomás, a freelance art director, already runs QuickDesign from his laptop's terminal. He wonders whether hooking it up in his browser assistant as well would create a second account, split his balance or force him to give up the command line.

None of that happens, according to the quickdesign skill's MCP reference in the anthropics/claude-plugins-community repository. QuickDesign has a CLI path (the local `quickdesign` binary) and an MCP path (a remote server at `https://app.quickdesign.io/api/mcp`). The reference says the two surface mostly the same tools and hit the same BFF, with the same identity and the same credit pool. Tomás does not have to choose one path. He can keep the CLI installed and also add the MCP server as a claude.ai connector. The word "mostly" matters: paid generation is currently CLI-only.